A command executed for the agent should find nothing usable if it looks for the credentials your worker signs in with, and it should fail if it tries to contact the cloud metadata server. That is the outcome to design for when self-hosting Claude Managed Agents (beta) sandboxes through a cloud platform, whether Claude Platform on AWS or Claude Models on Google Cloud (Anthropic managed). Blocking only one of the two is not enough. The requirement concerns where tool calls execute: in a location cut off from both.